**Response hit `max_tokens` with a server tool call hanging**

*Okay, so my async tool loop on the Claude Messages API handles `pause_turn` and `tool_use` nicely. Today a response stopped with `max_tokens` and contained a `server_tool_use` block that never got a result. I was about to append it to the history like any other reply. Good idea?*

Don't append it. When a response has an unfinished `server_tool_use` or `mcp_tool_use` call and its `stop_reason` is anything besides `pause_turn` or `tool_use`, omit that response from `messages`. `max_tokens` is one such value.

"Unfinished" means that no later block in the response has the call's `id` as its `tool_use_id`. Expect a possible prompt caching effect: a late async result sent after an omitted response can invalidate the cache from the previous result on.